**OAuth roles of MCP servers and clients**

A protected MCP server, in the Model Context Protocol (MCP) authorization specification version 2026-07-28, acts as an OAuth 2.1 resource server. It can accept protected resource requests that use access tokens and respond to them. An MCP client takes the role of OAuth 2.1 client, which means it makes those protected resource requests on behalf of a resource owner.